**Support reply: "Our refusals on Amazon Bedrock have no fallback credit token"**

Thanks for the report. You see refusals from claude-opus-5-6 on Amazon Bedrock, and none of them gives you a fallback credit token to send with the retry on a fallback model. The platform isn't the obstacle. Fallback credit is in beta on Amazon Bedrock (bedrock-runtime included), and also on the Claude API, Claude Platform on AWS, Microsoft Foundry and both the Anthropic managed and Google managed versions of Claude Models on Google Cloud.

Please check which of two situations your logs show.

*The token field isn't in the response at all.* Send the `fallback-credit-2026-07-01` beta on the first request, meaning the one that may be refused. Your client can't know in advance which request that will be, so the beta belongs on each request that you might want to retry with a credit.

*The field is there with the value `null`.* Look at whether the request read anything from the cache. A request with no cache read is the most common source of a `null` token, although other conditions also govern when a refusal has one.

Neither situation should stop your retry. Whenever a refusal arrives without a token, send the retry without one.

Once tokens start arriving, one platform detail will matter. Amazon Bedrock has no workspaces, so each token is bound to your caller identity. Send the retry with the same credentials as the refused request. Claude Models on Google Cloud (Google managed) binds tokens to the caller identity in the same way, in case you run the same client there.